A contractor named Yuki has been asked to review a client's federated access setup for Claude. She knows the request she wants to make, `GET /v1/organizations/federation_rules`, but she is unsure where the credential for it comes from.

This Claude API endpoint, List Federation Rules, needs an OAuth access token with the `org:admin` scope, and there are two ways to get one. The first is a login command:

```bash
ant auth login --scope org:admin
```

The second is a workload identity federation (WIF) rule, which can also be the origin of an `org:admin` token. Yuki is working from her terminal, so she runs the login command with the scope flag. If the client offers her an Admin API key instead, she has to decline it for this purpose, because the endpoint does not accept Admin API keys.